The `attachments` field on a `results.jsonl` row carries the input artifacts of an eval case in the claude-api skill's build-eval workflow. Each entry in the example below has a `kind`, a `ref` path relative to the flow root (`.claude/hillclimb/<flow>/`), and `alt` text. The full report viewer, `build-report.mjs`, renders these inputs above the first user turn of the case.

```json
"attachments": [{"kind":"pdf","ref":"baseline/inputs/case_3.pdf","alt":"source doc"}]
```